To bring a group of colleagues into a Claude Team or Enterprise organization at once, an Admin or higher role can type or paste their email addresses, split by commas or placed on separate lines, into "Bulk add." A single colleague is invited from Organization settings > Members by clicking "Add member," entering an address from an allowed email domain, choosing the seat type, assigning a role and permissions, and clicking "Add members," which sends the email invitation.